Fearing that bulk work would crowd out diners, a restaurant-booking service built a home-made throttle. It pauses menu-translation jobs whenever the live reservation assistant, which runs on the Claude Messages API, gets busy.

If the translations go through the Message Batches API, that throttle isn't needed to protect the assistant's rate limits. Usage of the Batches API does not affect rate limits in the Messages API, so menus can be processed asynchronously during the dinner rush without drawing on the live assistant's allowance.

The bulk side still has limits of its own, of two kinds. One applies to HTTP requests made to the Batches API. The other applies to the number of requests in need of processing. The developer removes the link to assistant traffic and paces submissions and status polling against these two batch limits.